A multiagent session in Claude Managed Agents (beta), where a coordinator agent delegates to subagents, is a poor fit for a small single-step task. Each delegation has two costs: a round-trip between the coordinator and the subagent, and a re-briefing, since the subagent has to be told what it needs for the job. A task that takes only one small step still incurs both.